**We pinned `server-side-fallback-2026-06-01`. Do we have to change it to use `"default"`?**

*Our Claude API wrapper hardcodes that beta. I assumed both beta versions accept the same values.*

They differ on this value. Under `server-side-fallback-2026-06-01`, a request containing

```json
{"fallbacks": "default"}
```

is rejected with a 400 `invalid_request_error`:

```text
fallbacks: Input should be a valid array
```

You have two ways forward. Change the pinned beta to `server-side-fallback-2026-07-01` and keep `"default"`. Or leave the beta as it is and replace the string with a list of entries that name the fallback models, three at most. Server-side fallback is a beta feature in either case.